Output length, counted in words or tokens, is a side-channel metric for an eval of a Claude app: a measurement that the runner (the script that runs the app on each input) can log per case in addition to output quality. Three more metrics of this kind are tool-call count, latency and cost. None of them replaces the quality grade. The app's owner decides which ones matter for the flow being tested.